Temur builds data pipelines and dislikes sitting idle while a long task finishes in his terminal. He wants to hand work off and keep typing on something else. He also has a session where he would like every slash command switched off, meaning the commands typed with a leading `/`.

Claude Code 2.0.60 covered both wishes. It added background agent support, so agents run in the background while the user works. For the second wish, it added a CLI flag that disables all slash commands:

```bash
claude --disable-slash-commands
```

When Temur later reads his git history, he notices a third change from 2.0.60: the model name was added to "Co-Authored-By" commit messages.